**Our MCP server follows the specification to the letter. Can I take it for granted that everything in it will work in Claude?**

Not automatically. Claude's client for MCP (Model Context Protocol) implements a subset of the specification, so a feature being in the spec doesn't guarantee Claude supports it. Resource subscriptions and sampling, for instance, aren't supported yet. Claude also brings specifics of its own that the generic spec won't tell you about: it has its own OAuth callback URL, and it has its own limits on size and on timeouts. When you plan a remote server for use as a Claude connector, check each feature you depend on against what Claude's client supports, and design within those limits.